A warehouse operations manager runs an agent that helps reorder stock. Anyone with the link can message it, and it accepts content from many outside feeds. He asks which change would do much to stop a stranger from taking it over with planted instructions.

Anthropic's Zero Trust for AI Agents guide points to reducing the attack surface, meaning limiting who or what can interact with the agentic system. The guide notes that this is a traditional security technique, yet calls it one of the most effective ways to mitigate prompt injection. If the system can be limited to trusted personnel and resources, a malicious actor's ability to hijack it is severely limited. For the manager, that means opening the agent only to his trusted staff and letting it draw only on resources he trusts.